**Q: We locked `allowedEgressHosts` down to a few domains in Claude Desktop on 3P. Does that mean nothing on the laptop can talk to anything else?**

No. The agent egress allowlist, which `allowedEgressHosts` sets in Claude Desktop on third-party (3P), doesn't limit all traffic from a device. Among the main cases, Web Fetch in the Claude tab and sandboxed shell commands pass through the allowlist and then go to your perimeter firewall.

Some other traffic isn't blocked by the allowlist and goes to the perimeter firewall directly, such as:

* Inference
* Hooks that run a command
* Unsandboxed shell commands
* Web Fetch in Code sessions

These lists aren't exhaustive. For traffic of the second kind, the perimeter firewall, your corporate network's control over what the device can reach, is the boundary that decides which hosts get through.